Reviewing five vendor proposals one after another takes as long as all five reviews combined. Since no review needs another's outcome, a Claude API application can send five separate requests at once, give each its own context, and collect only the finding from each. The overall wait becomes the duration of the longest review. These concurrent requests are subagents, and the approach applies only to subtasks that are independent of one another.